Season after season, an irrigation planner for orchards gained small conveniences: a weather line in the prompt, a greeting rebuilt on each call, a reminder inserted and later stripped. All of them now fire on the same request to Claude Fable 5.2, and the backlog groups them under one broad label.

For preserved thinking on the Claude API, where any change to earlier content invalidates later `thinking` blocks, several edits on one request is the usual case in a harness that grew over time. The unit of work then becomes the attribution line, not the break pattern. An attribution line is one printed line from `prefix_diff.py`, such as `messages[0] (user) content[0] (text) changed`, naming a single edit. The team runs the script on each conversation's first-break pair of requests, ranks the printed lines, and fixes every line in a separate diff.